**Worked example: a 40-line RFQ through quote-build**

A plant receives a request for quotation (RFQ) with 40 line items, one of them underspecified. The `quote-build` skill in the Claude for Manufacturing plugin uses this case itself, and says the result should be "39 prices and one question, not silence." It tells Claude to pass over any line on the intake form that has no quantity or no material, price the others, and list what is blocked.

For the 39 workable lines, Claude looks for comparable prior jobs. Each one is presented with the reason it counts as comparable and with the ways the new job departs from it.

Capability is flagged next, before any pricing. Machine hours for each operation then come from a labelled ladder of four rungs:

1. current routing
2. closed-job actuals
3. the confirmed design
4. first principles

Setup and run are held apart at every rung. If a routing has been superseded, Claude shows it but never prices from it, and a value labelled `probable_standard` never outranks rung 3, the confirmed design.

The cost is then built from six parts: material, labor, machine, setup, outside processing and tooling. Where the job has quantity breaks, meaning prices at several order sizes, setup is re-amortized at each one. Margin appears on a line of its own and is never buried.

Throughout, the cost basis stays visible. The skill regards a bare total such as $14,720 as useless, and it regards the same total as defensible once it is explained, as in "$6,100 is material at the price we paid on PO-8841 in June, plus 8% scrap."